`JsonValue.from(null)`, `JsonValue.from(true)`, `JsonValue.from(42)` and `JsonValue.from("Hello World!")` produce a JSON null, boolean, number and string, in that order. All four calls use the same `from(...)` method of `com.anthropic.core.JsonValue`, a class in the Anthropic Java SDK for the Claude API. No other route to a `JsonValue` is as straightforward as this method.

```java
import com.anthropic.core.JsonValue;

JsonValue nothing = JsonValue.from(null);
JsonValue flag = JsonValue.from(true);
JsonValue count = JsonValue.from(42);
JsonValue greeting = JsonValue.from("Hello World!");
```